**When a new conversation needs last week's decisions**

A writing assistant built on the Claude API may settle a style question on Monday and need the answer again the following week, in a separate conversation. Claude can handle this by saving the decision to a file and reading it back, since files in the `/memories` directory persist between sessions. Style decisions suit such a file, whereas API keys, passwords, tokens and other secrets must never be placed in one. The feature that provides this storing and retrieving of information across conversations is the memory tool.